**Q: I'm new to this. How does the enterprise-search plugin query our wiki, and can it look for an exact phrase?**

In Anthropic's enterprise-search plugin (GitHub repository anthropics/knowledge-work-plugins), the wiki appears under the placeholder `~~knowledge base`. The search-strategy skill gives two ways to search it.

Conceptual queries use semantic search with a `descriptive_query`:

```
descriptive_query: "API migration timeline and decision rationale"
```

Exact terms use keyword search with a `query`. To match an exact phrase, the terms are wrapped in escaped quotation marks, as in the second line here:

```
query: "API migration"
query: "\"API migration timeline\""
```